Marisol runs peer tutoring at her college and plans to study AI collaboration carefully so she can guide other tutors. She has found two similarly named courses on Claude Academy and cannot tell which to take first, or whether the student-focused one is enough on its own.

The order matters for her goal. AI Fluency for students touches only lightly on the foundational AI Fluency concepts. Participants who want a deeper understanding should finish AI Fluency: Framework & Foundations before they begin the student course. Since Marisol wants depth, her path is to complete AI Fluency: Framework & Foundations first and then move on to AI Fluency for students, which applies the 4D Framework (Delegation, Description, Discernment, Diligence) to learning and career planning.